Suppose a developer scanning the Claude Platform release notes finds something unfamiliar and wonders whether it could speed up an application. Five questions settle it. Could it cut the number of calls? Could the first token arrive sooner (a shorter TTFT, time to first token)? Could the model write fewer output tokens, or produce output faster? Could less time be spent outside the model? A feature, model or setting with a yes to any of these counts as a candidate latency lever.